At a veterinary telehealth startup, pet owners see Claude's reply fill the chat bubble as it streams. A TypeScript developer, tidying up, proposes deleting the branch that shows "We couldn't answer that one." His reasoning is that the SDK now retries declined questions on another model.

That branch should stay. What he registered is the Anthropic SDK's refusal-fallback middleware, a built-in hook that resends a request to a fallback model when Claude declines it through `client.beta.messages` with `stop_reason: "refusal"`. Streaming requests carry an exception: the middleware can hand the refusal back to the calling code without sending the request again. Having a fallback model still available does not rule this out.

The streaming handler therefore keeps its check for `stop_reason: "refusal"` and keeps a message ready for the pet owner, alongside the registered middleware.